A developer reading the math call sequence in the anthropics/k12-teacher-skills repository assumes that science lessons use the same lookups, including the ones for sub-skills and for earlier and later standards. He wants to confirm before testing a science lesson.

The assumption is wrong. For science, the `k12-lesson-differentiation` skill, which adapts a lesson into below, at and above tiers, lists three Learning Commons Knowledge Graph tools:

- `find_standard_statement` resolves the standard.
- `find_curriculum_lessons` finds the source lesson.
- `find_materials_for_lesson` retrieves that lesson's materials.

Two other tools, `find_learning_components_from_standard` and `find_standards_progression_from_standard`, return no data for science standards, and the skill tells Claude not to call them. The prior-grade and forward standards for a science lesson are identified from the lesson materials or Knowledge Graph data instead.